**Gateway operator here. Some Claude Code users reach Anthropic through us on their own claude.ai logins, with no key from us. Which headers do we have to pass along?**

Forward two things to Anthropic: the `Authorization` header, and the OAuth capability in the `anthropic-beta` header.

This traffic arises when a developer sets `ANTHROPIC_BASE_URL` to your LLM gateway without a gateway credential or company sign-in. Claude Code routes the requests through the gateway, while the developer's saved claude.ai subscription login remains the active credential. Any gateway that passes such requests on to Anthropic must forward both `Authorization` and that OAuth capability. The subscription's usage limits and billing apply to these requests.